**Getting the user cost report from Go**

A Go program that needs an organization's user cost report reads it from the analytics endpoint GET /v1/organizations/analytics/user_cost_report. Through the Anthropic Go SDK, each entry arrives as an `anthropic.BetaAnalyticsCostUsersItem`, wrapped in a `*pagination.ReportPageCursor` page rather than a `*pagination.PageCursor`. The beta call that produces this page takes `anthropic.BetaOrganizationAnalyticsUserCostReportListParams` as its query and is named `client.Beta.Organization.Analytics.UserCostReport.List`.

```go
page, err := client.Beta.Organization.Analytics.UserCostReport.List(
	ctx,
	anthropic.BetaOrganizationAnalyticsUserCostReportListParams{},
)
if err != nil {
	return err
}
```